**New to vaults in Claude Managed Agents. When my agent calls an outside service, can I choose which part of the request a stored secret ends up in?**

Yes, for environment variable credentials. On June 30, 2026, Claude Managed Agents vaults added a setting on that credential type called `injection_location`. The credential's value is substituted at egress, meaning as the agent's request goes out, and `injection_location` controlled where that substitution happened. There were three options: the headers of the agent's outbound request, the request body, or both. Pick the one that matches where the outside service expects the secret, such as the headers for a service that reads its key from a header.